**Rerunning `axt-verify` on the original `--state` file after upgrading**

`axt-verify` checks the Access Transparency transparency log (beta) and stores its progress in the `--state` file. If all new events fail their inclusion proofs simultaneously and your release is not the newest, copy that file, keep the copy with the failing output, and point the newest release at the original:

```bash
go install github.com/anthropics/axt-verify/cmd/axt-verify@latest

axt-verify --org 25f6429a-3293-49bf-afed-cb312911554b \
  --state /var/lib/axt-verify/25f6429a-3293-49bf-afed-cb312911554b.state \
  run
```

Failures that remain after the upgrade are a security finding. So are failures seen when you were already on the newest release.